Email notices about stopped requests on Claude Platform on AWS go to different addresses depending on the cause:

* The usage tier's monthly spend cap notifies the organization's **Email recipients** and the address used at AWS Marketplace sign-up.
* An organization spend limit notifies only the organization's **Email recipients**.
* A workspace spend limit notifies the workspace's **Email recipients**, set under **Workspace limits** in the Claude Console, falling back to the organization's when the workspace has none. The AWS Marketplace sign-up address is notified as well.